Claude Desktop's built-in Microsoft 365 connector changed how it routes traffic in v20.24353.0, released 2027-01-05. The change applied where the proxy script named by `egressProxyPacUrl` sends Microsoft Graph direct: in that case the connector began following the script for its other hosts as well. When the proxy can't carry Microsoft sign-in, SharePoint, or `*.svc.ms`, the script should return `DIRECT` for those hosts.